`httpx2.alias_httpx()` points tools that hook `httpx` at `httpx2`, the HTTP library used by v1 of the Anthropic Python SDK. It matters for projects that mock HTTP with `respx`, `pytest-httpx` or `vcrpy`, and for those using OpenTelemetry or Sentry `httpx` instrumentation. The call has to run before anything imports `httpx`. Without it, these tools keep running after the upgrade from `0.x` but silently stop seeing the SDK's requests.

```python
import httpx2

httpx2.alias_httpx()  # run before anything imports httpx
```